**Could someone paste a working policy document for a CI/CD role that only provisions workspaces? We're on Claude Platform on AWS, and I keep second-guessing the `Resource` line.**

Here is the provisioning pattern, a single Allow statement:

```json
{
  "Version": "2012-10-17",
  "Statement": [
    {
      "Effect": "Allow",
      "Action": [
        "aws-external-anthropic:CreateWorkspace",
        "aws-external-anthropic:GetWorkspace",
        "aws-external-anthropic:ListWorkspaces",
        "aws-external-anthropic:UpdateWorkspace",
        "aws-external-anthropic:ArchiveWorkspace"
      ],
      "Resource": "*"
    }
  ]
}
```

The wildcard on the `Resource` line is intentional. Both `CreateWorkspace` and `ListWorkspaces` operate at the account level, so pointing them at a workspace ARN does nothing. A role holding this IAM policy can create, read, list, update and archive workspaces, and it receives no inference permissions from it.